# Code review: a PHP stream consumer that reports false successes

The function below consumes a Claude API stream from the Anthropic PHP SDK, with Guzzle 7 as the HTTP client. The caller supplies `$show`, which prints an event.

```php
use Anthropic\Core\Exceptions\OverloadedException;
use Anthropic\Core\Exceptions\APIException;

function consume(iterable $stream, callable $show): string
{
    try {
        foreach ($stream as $event) {
            $show($event);
        }
        return 'complete';
    } catch (OverloadedException $e) {
        return 'overloaded';
    } catch (APIException $e) {
        return 'failed';
    }
}
```

**Comment 1: `'complete'` is unproven.** When the server closes the connection in mid-stream, the loop ends with no error. Track whether a `message_stop` event arrived, and return `'complete'` only in that case.

**Comment 2: a reset escapes both handlers.** With Guzzle 7, a connection reset in mid-stream raises PHP's `\RuntimeException`. `APIException` covers the SDK's errors except a dropped stream, and the PHP SDK has no class for a drop. Add a last handler for `\RuntimeException`.

**Comment 3: `OverloadedException` is too narrow.** It stands for status 529. An error event in a stream never matches a status class or an error-code class, because its HTTP status is the stream's 200 or is missing. A 503 response with type `overloaded_error` also bypasses it and counts as a 5xx.

**Comment 4: catch `APIStatusException` and call `getType()`.** That class receives every error response and every stream error event, and `getType()` returns the error's `type`. Ruby's `APIStatusError` and Java's `AnthropicServiceException` have the same reach. A port to Go or Rust checks stream events separately, with `errors.As(stream.Err(), &apierr)` and `Type()` or with `StreamError::Event(error)` and `error_type()`.